A business development rep has looked over the people Claude suggested for the missing roles at a target account. He likes three of them and wants them stored in Common Room and grouped with his other fourth-quarter targets.

The last step of the buying-committee workflow, in the account-research skill of the Common Room plugin (Anthropic's knowledge-work-plugins repository), handles this. The candidates came from Prospector, where the skill has Claude look for people not in the workspace. Claude saves the chosen ones with commonroom_create_object, passing each one's `prospectorContactId`. If the rep asked, it also adds them to a segment.

Both actions wait until the user approves the names, so candidates he passed over are never written. After saving, the skill has Claude offer outreach through compose-outreach, which gives the rep a way to start writing to the three new contacts.